**Q: I remember Anthropic writing about a "verification subagent" pattern. Is generator-verifier the same idea under a new name?**

Yes. Anthropic introduced it as the verification subagent pattern in an earlier post on when multi-agent systems provide value. Its April 10, 2026 article "Multi-agent coordination patterns: Five approaches and when to use them" uses the broader generator-verifier framing instead. The stated reason is that the generator need not be an orchestrator, meaning a lead agent that plans work and delegates tasks to subagents. In generator-verifier, one agent produces an output and another accepts it or rejects it with feedback. Anthropic describes it as the simplest multi-agent pattern and among the most deployed.